# Decision guide: may this Linked billing refresh token be sent again?

Use this guide when a customer token refresh fails at `auth.claude.com` in Linked billing (Claude Platform OAuth, beta). The deciding question is whether the refresh token arrived and was used.

| Outcome | State of the token | Action |
| --- | --- | --- |
| Server unreachable, connect timeout included | Never sent | Retry later |
| `429` | Nothing revoked | Wait, resend |
| `503` refusal | Nothing revoked | Wait, resend |
| Other `4xx`, not `invalid_grant` | Nothing revoked | Fix, resend |
| Other `5xx`, or network drop after sending | Possibly used | One immediate resend |
| Read timeout | Refresh possibly still running | No resend |
| `invalid_grant` | Unusable now | Stop sending |

A `503` qualifies as a refusal only with two marks: a `retry-after` header, and `"type": "error"` at the body's top level. Missing either one, it belongs with the other `5xx` responses. Waits last at least the `retry-after` value, and a `429` without that header calls for backing off.

For a fixable `4xx`, read the error code:

* `unauthorized_client`: look at `error_description`, which usually gives the cause, for example no default workspace or `offline_access` removed from the app.
* `invalid_client`: the client assertion, the JWT that authenticates your app, failed.
* `invalid_scope`: either the request included a `scope` parameter or the app lost `billing:attribution`.
* Others, such as `invalid_request`: correct the request.

The single immediate resend has to be received within 30 seconds of the token's replacement. Count from your first send and leave room for arrival. Keep and use only the new tokens if it returns them; in every other case, including when it can't leave in time, stop sending that token.

After a read timeout, or a lost answer you can't recover, stop refreshing that customer and link them again.